`toolTimeoutSec` on a `managedMcpServers` entry in Claude Desktop on 3P is the maximum number of seconds Claude waits for one tool call to that MCP server. For those calls it takes the place of `mcpToolTimeoutSec`; left empty, that MCP tool call timeout applies. It must be a whole number from 5 to 3600, and any other value is ignored. Progress messages from the server do not extend the limit. Time a user spends on a sign-in or consent step during the call counts, so servers that ask for sign-in need a generous value.

```json
"toolTimeoutSec": 600
```